**Q: I've used the agent and environment methods in the Anthropic TypeScript SDK already. Do sessions follow the same pattern? I guessed the list type would be `BetaManagedAgentsSessionsPageCursor`.**

The method pattern is the same, but your guess at the list type is missing a word. In the beta namespace, `client.beta.sessions.list({ ...params })` calls GET /v1/sessions and returns `BetaManagedAgentsSessionsBidirectionalPageCursor`, with "Bidirectional" in the name.

The single-session methods are these:

```ts
client.beta.sessions.create({ ...params })              // POST /v1/sessions
client.beta.sessions.retrieve(sessionID, { ...params }) // GET /v1/sessions/{session_id}
client.beta.sessions.update(sessionID, { ...params })   // POST /v1/sessions/{session_id}
```

Each of the three returns a `BetaManagedAgentsSession`. To fetch or modify an existing session, pass its ID as the first argument to `retrieve` or `update`; `create` needs only the params object.